**`CI_JOB_TOKEN` permissions for Claude Code in GitLab CI/CD**

`CI_JOB_TOKEN` is one of the tokens that a Claude Code job in GitLab CI/CD (beta) can rely on to act on the project. It needs sufficient permissions for that project. If the job can't write comments or open merge requests, check those permissions. The alternative is a Project Access Token with the `api` scope, used in place of `CI_JOB_TOKEN`. Keep any such credential in GitLab CI/CD variables and out of the repository.